**`StrictHostKeyChecking` and changed host keys in Claude Desktop**

`StrictHostKeyChecking` in a host's `~/.ssh/config` entry doesn't make Claude Desktop accept a changed host key. With the device's OpenSSH client, a key that differs from the one on record is refused, whatever value the entry gives that setting. The exception is another SSH setting that applies to the host and turns the check off. For a host on a loopback address, this line is one example:

```
NoHostAuthenticationForLocalhost yes
```